Two separate services power a translation agency's invoicing bot. One starts conversations with Claude Opus 5.6, and the other posts lookup results when Claude's script is waiting for data. The second service has its own configuration, listing only the agency's invoice tool.

That list is incomplete for programmatic tool calling on the Claude API, the feature in which Claude calls tools from code in a code execution container. Paused code can resume only when the continuation request still includes the code execution tool in `tools`:

```python
{"type": "code_execution_20260120", "name": "code_execution"}
```

The list has a second effect. Whatever definitions arrive on the continuation are the ones that Claude and the running code can use for the rest of the turn. The fix is for both services to share one `tools` array, so the continuation repeats the original request's definitions. The feature requires tool version `code_execution_20260120` or later.